**Listing only expired, archived, inactive or active API keys**

When you want just an organization's expired API keys, or just the archived, inactive or active ones, the Claude API can do the filtering. Call List API Keys at `GET /v1/organizations/api_keys` and give it the state you want, spelled `"expired"`, `"archived"`, `"inactive"` or `"active"`. The optional query parameter that carries this value is `status`, so `?status=expired` restricts the page to expired keys.